An internal tool for a travel agency lets a Managed Agents session propose booking changes, and a manager accepts or rejects each one in a chat app. Managers often take minutes to respond. The Rust client awaits the answer inside its event loop, so the agent's messages stop appearing until someone clicks.

With the beta Managed Agents methods in the Rust SDK, a tool call whose `evaluated_permission` is `Ask` waits for a confirmation, built with `BetaManagedAgentsEventParams::user_tool_confirmation(id, decision)`. Awaiting the manager inline means the loop answers one call at a time.

Move the wait and the confirmation into a task started with `tokio::spawn`, and let the loop return to `stream.try_next()` on the session's SSE stream. Slow custom tools, which the client runs itself, get the same treatment. For code that blocks rather than awaits, use `spawn_blocking`.